**I was told `/rewind` in Claude Code never undoes anything a Bash command did. So if Claude edits a file and then runs a formatter on it from the shell, the formatting survives a rewind, right?**

No, that rule is too broad. Once Claude has edited a file with its file editing tools in your conversation, `/rewind` also undoes changes that Bash commands make to that file afterward. In your example Claude edited the file first, so the formatter's later changes to it are reverted when you restore code to an earlier checkpoint.

What you heard holds for files that only Bash commands changed. Claude Code doesn't track those, so they stay as they are after a rewind, and reverting them takes version control, such as Git.